Someone who wants to learn how to work alongside AI in a way that is both safe and effective can study the AI Fluency framework, which is built on four Ds: Delegation, Description, Discernment, and Diligence. Claude Academy teaches this framework in its collection titled "Collaborating with AI".